The LIMS import considerations in the instrument-data-to-allotrope skill's flattening guide (bio-research plugin, anthropics/knowledge-work-plugins) are four pieces of advice for loading flattened ASM data, meaning hierarchical ASM JSON converted to a flat table, into a laboratory information management system. Column names should match the field names of the LIMS schema. Timestamps should use the ISO 8601 date format. Sample IDs should match sample identifiers that already exist in the LIMS. The person importing should also check whether the LIMS expects units in separate columns or embedded in the values.